`text_editor_20250728` holds the latest entry in the change log of the text editor tool, the Anthropic-defined tool Claude uses to view and modify text files. Released on July 28, 2025, it fixed some issues and introduced `max_characters`, an optional parameter that controls truncation when large files are viewed. In every other respect it matched `text_editor_20250429`. With the Python SDK, the tool definition in a Messages API request looks like this:

```python
tools=[
    {
        "type": "text_editor_20250728",
        "name": "str_replace_based_edit_tool",
        "max_characters": 10000,
    }
]
```